# Design Note: Repository Skills and the Trust Boundary

**Context.** A Claude Managed Agents session (beta `managed-agents-2026-04-01`) that mounts a GitHub repository through the `github_repository` resource gets more than source files. At startup, the root `.claude/skills` directory is scanned, and whatever skills it holds are made available to the agent. A skill is a set of instructions, optionally with scripts and resources.

**How the content reaches the agent.** The agent is shown each skill's name, description and sandbox path. Once a task matches, it reads the `SKILL.md` file, written in the same format as an uploaded custom skill, plus any bundled scripts or resources.

**Risk.** That content counts as agent instructions, so it sits inside your trust boundary. Anyone able to commit to the mounted repository can add or change files under `.claude/skills/`. Possible routes include a merged external pull request, a compromised dependency or an ordinary contributor. The platform loads the result at session start without any review step. Injected instructions matter because session tools such as `bash` and `web_fetch` let the agent run commands and fetch URLs, which gives those instructions real capability.

**Decisions.**

1. Mount only repositories that you trust.
2. Audit `.claude/skills/` before mounting any repository that has external contributors.
3. Audit the state that will actually load. The scan runs once, against the branch or commit in the resource's `checkout`, or against the default branch when no `checkout` is given.

**Timing.** Commits pushed while a session runs are not picked up by it. A corrected skill therefore takes effect only in a new session.